Matching from the beginning of a URL path in a Claude Tag allow or block rule requires a leading `^`. With it, `^/docs/` picks out only what lies under `/docs/` and skips the bare `/docs`. Without it, `/docs` also fits `/docs-old` and `/private/docs/plan`, since a match may occur at any position. Query parameters can't be targeted, because only the decoded path is compared. These RE2 regular expressions go in `path_patterns`, a match field of a Bundle's domain entry in the beta Claude Tag API for Claude Enterprise organizations.